**Q: I found a file called `hiring_decision.md` in Anthropic's cookbook repo with burn rates and salaries in it. Are those real numbers from an actual startup?**

No, they are invented. The file is `claude_agent_sdk/chief_of_staff_agent/output_reports/hiring_decision.md` in the anthropics/claude-cookbooks repository on GitHub. It is a sample output report in the chief of staff agent's folder, among the recipes for the Claude Agent SDK. Its title is "Budget Impact Analysis: Hiring 3 Senior Engineers", it is dated December 4, 2024, and its header says it was prepared by "Chief of Staff, TechStart Inc". TechStart Inc is a fictional company, and every figure in the report, from the $10M in cash to the $200,000 base salary, is made-up sample data.